**How specific does a risk item have to be in the business-pulse brief?**

Very specific. The business-pulse skill, part of Anthropic's small-business plugin in the GitHub repository anthropics/knowledge-work-plugins, produces a one-page business snapshot called the pulse. It tells Claude that every risk entry must name a particular record and a next step. The skill calls a line like "some overdue invoices" useless. Its example of an actionable entry is "USD 3,400 from Acme Corp, 47 days overdue, no response since Mar 12," which gives the amount, the customer, how late the invoice is and when the customer last responded.